**We tuned our pipeline at `high` effort on Claude Sonnet 5.5. Will pinning `high` on Claude Sonnet 5.6 reproduce the same amount of thinking?**

Don't count on it. An effort level doesn't mean the same amount of thinking on each model, so `high` on Claude Sonnet 5.6 isn't a copy of `high` on Claude Sonnet 5.5. Run several levels against your own tasks and choose from the results.

You do need to pin the level if `high` is what you want. Claude Sonnet 5.5 uses `high` when a request doesn't specify effort, while Claude Sonnet 5.6 uses `medium`. The API raises no error over this, so a request that leaves effort unset moves to `medium` without notice.